Six engineers on a mobile team each use Claude Code, and each has separately told it to stop importing a deprecated date library. The lead keeps a private list of such corrections and pastes it into new sessions.

The Claude Code team recommends putting these rules in a single `CLAUDE.md` file at the repo root, checked into git, with the whole team contributing. The key practice is to add to `CLAUDE.md` anytime Claude does something incorrectly, so that it knows not to repeat the mistake.

Nobody has to word the rule alone. After each correction, an engineer can end with:

```
Update your CLAUDE.md so you don't make that mistake again.
```

The Claude Code team finds Claude very good at writing rules for itself. Once the change is committed, all six engineers share the date-library rule through git.